The content rewrite guide in the seo-ai-visibility skill, part of Anthropic's small-business plugin, takes a firm line on location pages, the pages a business makes for individual towns it serves: "Real local pages, or none." It says that ten pages differing only in the town name are duplicate content. According to the guide, search engines discount such pages and AI assistants learn nothing from them.